**Drawing the floor view with incomplete geometry**

The floor view in `daily-production-report` can still be drawn when two pieces of geometry are absent from a saved layout. A zone given without outline points, such as this one, is drawn as its box:

```
Cell A (0.03,0.06,0.44,0.40)
```

A layout that lacks the drawing's width-to-height ratio, normally stored on the `Aspect` line, falls back to the bounding box of all its zones. Both fallbacks are specified in the floor layout contract of the claude-for-manufacturing plugin.